**Q: Claude's theory-of-change diagram marked one link as strong, but it's the one I've been privately worried about. Should I just trust Claude?**

Don't defer automatically. The assumptions Claude surfaces under each arrow are a reading of your program, not a verdict, so compare them with your own understanding. When Claude rates as strong an arrow that concerns you, tell it in chat what you have seen. The note under that arrow can then be rewritten around your evidence. In a mentoring program, for example, you might doubt the link between consistent meetings and a trusting relationship. Describe what you have observed about that step and ask Claude to revise the note.